`MessageStream`, imported from `@anthropic-ai/sdk/lib/MessageStream`, has a `fromReadableStream` method that rebuilds a Claude stream in the browser from the body of a server's relayed response. The result offers `.on("text")` for text deltas and `finalMessage()` for the complete message, and it works with no API key. It receives whatever the server relayed, which with `stream.toReadableStream()` means every event, including thinking and tool calls, unless the server sends only the text.

```typescript
import { MessageStream } from "@anthropic-ai/sdk/lib/MessageStream";

// res is the server's response
const stream = MessageStream.fromReadableStream(res.body!);
const message = await stream.finalMessage();
```